**Q: Bootstrap server, `remoteFileDownloads`: top level or nested?**

Nested. In the bootstrap response that delivers configuration to Claude Desktop, `remoteFileDownloads` belongs inside the `codeSurface` object:

```json
{
  "codeSurface": {
    "remoteFileDownloads": "limited"
  }
}
```

The key chooses which files users can download from an SSH host or a Code session in WSL, with `limited`, `all`, or `none` as its values. It needs Claude Desktop 5.1231.0 or later, and a new value from the bootstrap server applies without a relaunch. One exception affects precedence: a device profile made up only of app-behavior keys that also holds `remoteFileDownloads` overrides what the bootstrap server sends.